**Q: For local development I'd love to skip key management. Will Anthropic's Workload Identity Federation take an unsigned token with `alg` set to `none`?**

It won't. At exchange time, Anthropic rejects `none`, and it also rejects the shared-secret HMAC algorithms `HS256`, `HS384` and `HS512`, so those offer no shortcut either. The JWT must be signed with an asymmetric algorithm from the RSA or ECDSA families: ES256, ES384, ES512, RS256, RS384, RS512, PS256, PS384 or PS512.

There is a second requirement in the header. It must carry a `kid` (key ID) that matches a key in the issuer's JSON Web Key Set (JWKS), and a token without `kid` is refused. Your development issuer therefore needs a key pair, a JWKS containing the key, and that key's ID in every token header.